**What do I build in Salesforce so Claude Tag has something to authenticate with?**

Create a connected app in Salesforce; an External Client App works as well. Two settings matter for the Claude Tag Salesforce connector. First, enable the client credentials flow on the app, since the connector uses the OAuth 2.0 client credentials flow. Second, set a dedicated integration user as the app's run-as user, which is the Salesforce user that Claude's calls run under.

Salesforce walks through the steps in its guide "Configure a Connected App for the OAuth 2.0 Client Credentials Flow". Once the app exists, give the integration user a Permission Set covering only the objects and fields Claude should reach, with read-only as the recommended start.